**With MCP tasks I add a `task` parameter to the call when I want async execution, right? That's how I did it on the 2025-11-25 spec.**

That was the experimental design. In the Tasks extension of SEP-2663 (created 2026-04-27), the client expresses no task preference on the request, and the server alone decides. Once the extension is negotiated, the server MAY answer any supported request with a `CreateTaskResult`, the task handle that the client polls, in place of the standard result such as `CallToolResult`. It makes that choice at its own discretion, request by request.

Your client's declaration of the `io.modelcontextprotocol/tasks` capability only says that it supports tasks. It does not mean the client requires one for that call. SEP-2663 is a historical record, and the current MCP specification is authoritative.